**Q: Can I join all the streamed deltas from a Managed Agents session and store that as the final message?**

Don't treat it as final. In Claude Managed Agents streaming (beta header `managed-agents-2026-04-01`), the concatenated deltas of a preview form a prefix of the buffered `agent.message` event's text. They are not necessarily the whole text, because deltas may be shed under load. The buffered event is the one that carries the complete content.

The prefix guarantee keeps reconciliation simple: when the buffered event arrives, replace the preview with it in a single step. The Python SDK has a helper that does this, and you run one accumulator per stream connection:

```python
from anthropic.lib.sessions import accumulate_managed_agents_event

snapshot = None
for ev in stream:
    if ev.type in ("event_start", "event_delta", "agent.message"):
        snapshot = accumulate_managed_agents_event(snapshot, ev)
```